Biomarker discovery, disease research and drug development rely on detecting proteins in materials such as blood plasma and tissue and measuring how much of each is present. One open source tool that helps researchers do this has been actively developed since 2008 and is maintained at the MacCoss Lab of the University of Washington. The software is called Skyline, and its principal developer is Brendan MacLean.